# Questions and answers before starting a Claude Sonnet 5.6 migration

**Which code do the standard migration steps cover?**
They cover code that calls the Messages API. An agent built on Claude Managed Agents moves to a new model through its own, separate steps.

**What is the first edit?**
Find the ID of the model now in use and swap it for the Claude Sonnet 5.6 ID of your platform. Typical strings to search for are `claude-sonnet-5-5`, `claude-sonnet-5`, `claude-sonnet-4-6`, `claude-sonnet-4-5`, `claude-sonnet-4-20250514`, `claude-haiku-5-5` and `claude-haiku-4-5`.

**What goes in its place?**
Use `claude-sonnet-5-6` on the Claude API, Claude Platform on AWS, Microsoft Foundry and Claude Models on Google Cloud, whether Anthropic managed or Google managed. Amazon Bedrock is the exception and takes `global.anthropic.claude-sonnet-5-6` on `bedrock-runtime`.

**Is there a dated version to pin?**
No. Unlike `claude-sonnet-4-20250514`, the new ID carries no date suffix. It is fixed, and it has no separate alias.

**Why does my SDK have no constant for the model?**
The installed version is probably too old. Updating to the latest version of the SDK provides the Claude Sonnet 5.6 constant.

**Can Claude do the work?**
The `/claude-api` command helps in two ways. This prompt migrates an existing project:

```text
/claude-api migrate this project to claude-sonnet-5-6
```

This one only reports what would break and leaves the code as it is:

```text
/claude-api list what breaks moving to claude-sonnet-5-6. Don't edit code.
```